A heavyweight software project may need room for a gate ramp, metrics with thresholds, rollback steps, a "goes wrong at 50%" runbook and a definition of "done"; these go in a Rollout & rollback tab. Review or adversarial findings go in Findings & fixes, where earlier rounds sit inside `<details>`. Protos, topology, file-by-file notes and trust boundaries, marked as boundaries, go in Architecture. All three tabs are optional in the project-artifact skill (anthropics/claude-plugins-official), under its rule to "add a tab only when there's real content".